**How Claude Code subagents protect the main context window**

Claude Code subagents are isolated assistants that perform delegated tasks, and they keep the main context window clean. The context window is the space that holds the content of the ongoing conversation. A subagent does its work elsewhere and returns just the information needed from the task, so the main conversation stays focused.